**One case scored badly in `claude plugin eval` and all I have is a number. How do I find out why?**

Open `report.html` and go to that case. Its with-plugin runs are listed first, followed by the baseline runs made without your Claude Code plugin. Under each run you'll see its graders, the pass/fail checks on what Claude produced, each with a pass or fail chip.

Start with the failed graders. They are already expanded and show their explanation. For an `llm` grader, where a judge model does the grading, the report additionally displays the judge's votes and the evidence the judge was shown. Those details are where you learn why the run scored low.